To catch an unexpected editor of Security posture attestations, alert whenever one is recorded, changed, saved again, or cleared by somebody outside your approved group. Only two kinds of actor pass quietly: a `system_actor` and a `user_actor` on your list. This generic query runs over stored Compliance API Activity Feed activities:

```sql
type == "org_security_control_attestation_updated"
AND actor.type != "system_actor"
AND NOT (actor.type == "user_actor" AND actor.user_id IN allowed_user_ids)
```

The permitted `user_id` values live in your security information and event management (SIEM) system, here under the name `allowed_user_ids`.